Permissions and client authentication can be edited on a live Linked billing app (Claude Platform OAuth, beta) without starting an Anthropic review. Four other settings do start one: the name, the logo, the homepage, and the redirect URIs. Changing any of those limits new connections to test users until Anthropic approves the change, and the limit stays if Anthropic rejects it. Invoiced billing, where Anthropic invoices your organization for its API usage, removes review altogether: neither publishing the app nor any later change is reviewed.